`_py_type`, `_repr` and `isTable()` are shared helpers whose homes were fixed by amendment A2 of the run1-toml Translation Rulebook (toml 0.10.2, Python to TypeScript) in anthropics/code-migration-kit-with-claude-code. `_py_type` lives in `tz.ts`; type-keyed dispatch dicts become a `Map` keyed by its tags (`'str'`, `'bool'`, `'int'`, `'float'`, `'list'`) plus constructor refs for classes. `_repr`, which emulates `%r`, is also in `tz.ts`, and fan-out files import it, never re-derive it. `isTable()`, exported from `decoder.ts`, is defined as:

```
Object.getPrototypeOf(v) === Object.prototype || null
```

`Decimal` is dropped because the number path covers it, and numpy/pathlib encoder subclasses stay as no-op shims with their original names.